After asking a model to review each of 1,200 test cases for a recipe app built on the Claude API, a developer is left with 1,200 paragraphs of commentary and no way to count the problems.

The per-case eval auditor, an isolated model call for each case, should return a structured JSON verdict:

```
{"case_id": "...", "flags": {"ambiguous": {"flagged": bool, "reason": "..."}, ...}, "overall": "ok" | "review" | "broken"}
```

Each entry in `flags` names an issue type, such as `ambiguous` or `gold_suspect`, with a boolean and a reason. The `overall` field takes one of three values: `ok`, `review` or `broken`. To aggregate, the developer clusters the verdicts by flag type and surfaces the top issues with example case IDs. The recipe team can then open a few `gold_suspect` cases by `case_id` and look at the references directly.